Names in an SDK or API may not stay the same from one version to the next, so a Zoom Video SDK Unity integration should have its current names checked against the docs or raw docs before it is released. One raw-docs location for that check is `tools/zoom-crawler/raw-docs/developers.zoom.us/docs/video-sdk/unity/`. This caution comes from the Video SDK Unity 5-Minute Preflight Runbook in the Zoom plugin of Anthropic's knowledge-work-plugins repository.